The Claude GitHub App is the author of pull requests that Claude Tag opens. Branch protection with required reviews therefore still demands a human approval. It doesn't stop the person who asked from approving their own request, though, because GitHub blocks only the pull request's author. Under Legacy, the earlier Claude in Slack, the asker was the author. To make sure a second person reviews Claude Tag's work, require two approving reviews in the branch protection rule and dismiss stale approvals on new commits.